When someone can't create an admin credential in the Claude Console, two conditions are worth checking. First, is the account an individual one? Such accounts can't make Admin API keys, and using the Admin API means setting up an organization. Second, does the person hold the admin role in that Claude Console organization? That role is required to create a Console Admin API key.